**What does `success` mean in a telemetry destination test result?**

It means the destination replied to the test span with a 2xx HTTP status. The Claude API's beta Test a Telemetry Destination endpoint, `POST /v1/organizations/telemetry_destinations/{destination_id}/test`, sends one span named `anthropic.test`. When the destination answers it with any 2xx code, the `result` field holds a `BetaTelemetryDestinationTestSuccess` object:

```json
{"type": "success"}
```

The 2xx in question comes from your destination. It is separate from the 200 that the Claude API itself returns, which you get for failed tests as well.